**Design note: outbound model traffic from a self-hosted Claude Managed Agents server**

*Context.* In self-hosted Claude Managed Agents, our applications, the server (`cma-server`), its database, and our workers all run inside our network. The model does not. It runs at Anthropic or at an inference provider that we choose, meaning the service that answers model calls. This note records what those calls contain.

*Payload.* Every time the agent needs the model, the server transmits the conversation up to that point. Tool inputs and tool results are part of it. If the agent runs a shell command in one of our sandboxes, the command and its result appear in the conversation that goes out with later model calls. Hosting the service keeps the storage of agents, sessions, and session history with us, and the conversation still travels to the provider.

*Destination.* The Claude API receives these calls unless we configure something else. The other choices are Amazon Bedrock, Claude Models on Google Cloud (Google managed), Microsoft Foundry, and a model gateway of our own.

*Identifiers.* A call that goes to the Claude API includes three kinds of ID along with the conversation: the ID of the session, of the session's agent, and of the session's environment.

*Authentication.* The server authenticates these calls with the inference credential. Its form follows the destination: a Claude API key, a cloud provider's credential, and a gateway's token are examples. We will place it with the server and leave it off applications and workers, which don't need it.